Switching an agent from Claude Haiku 4.5 to Claude Haiku 5.5 changes what remains in context once a tool exchange is over and a new `user` turn begins. With Claude Haiku 4.5, the Claude API discards the finished cycle's thinking block by itself when it is sent back. With Claude Haiku 5.5, a model that keeps previous thinking blocks, the same block stays. A developer who wants it gone on such a model uses thinking block clearing.